**Comparing Claude API latency fairly when load changes**

Latency on the Claude API changes with service conditions, so timing all runs of one variant and then all runs of another can mislead. Interleaving helps: each round calls every variant once, which exposes them all to any shift in load. After three rounds, the default, each measurement is summarized by its median. The Claude Cookbook's latency notebook packages this as the Python function `compare()`. In its core loop, `variants` maps a label to a function that returns a dict of numbers.

```python
runs = {label: [] for label in variants}
for _ in range(3):  # alternating, so a change in load hits every variant
    for label, run in variants.items():
        runs[label].append(run())
medians = {
    label: {k: statistics.median(r[k] for r in got) for k in got[0]}
    for label, got in runs.items()
}
```